**Q: I assumed Claude runs my functions itself when I give it a tool through the Messages API. Is that right, and will the Claude Academy tool use course explain it?**

For a tool that you define, Claude doesn't run it. The basic round trip with the Messages API has three steps: Claude calls a tool you defined, your code runs that tool, and the result returns to Claude.

The Claude Academy course "Tool use with the Messages API" doesn't teach that first round trip. It assumes the loop already works in your code and starts with the problems that come later, such as Claude choosing the wrong tool. If you haven't written the loop by hand at least once, Claude Platform 101 is the course to take first.